**Q: I thought plugin skills in Claude Cowork were fixed. I keep giving the same corrections after running /call-summary. Am I stuck repeating them?**

You aren't. A plugin skill such as /call-summary, the Sales plugin skill that clusters call transcripts into themes, is a starting point meant to be customized with your own practices and expertise. After working through a task and giving your feedback, send a prompt like this:

```
Make what we've done in this task so far into a skill, or edit the /call-summary skill with my feedback.
```

It takes a few minutes of conversation, and from then on the skill runs with your standards.